Priya runs the front end for a small furniture shop's website, and she keeps failing to describe in words the card layout she has in her head. She would rather drag a few settings around, look at the result, and hand Claude a precise request afterward.

The Playground plugin fits this problem. It lives at `plugins/playground` in Anthropic's `claude-plugins-official` GitHub repository, and it creates interactive HTML playgrounds. Each playground is a self-contained, single-file explorer. Priya would configure her layout visually through its controls, watch a live preview of the result, and then copy out a prompt describing what she settled on. Because the whole explorer is one HTML file, the controls, the preview and the prompt all sit together in that file.